**Q: Search, onboarding chat, billing help, drafting, triage, translation: all of these run on Claude in our app. Only drafting is changing this sprint. How wide should the eval be?**

**A:** Cover drafting and nothing else. An eval (a set of inputs, a way to run the app on each, and a way to grade each output) for a Claude-powered application should be scoped to a single flow. The "grand unified eval" that spans every flow is a known failure mode of eval-building. Six flows mean six evals, but that count is not a to-do list for today. Build the one you currently need, which here is drafting, and stop there.